A contractor named Beatriz has been handed nothing but the URL of a protected Model Context Protocol (MCP) server for a hotel booking system. Her HTTP client has to work out who issues tokens and how to talk to that party, and she has been tempted to hard-code guesses.

Authorization server discovery in the MCP authorization specification, version 2026-07-28, answers both questions in two parts. First, the MCP server advertises its associated authorization servers through OAuth 2.0 Protected Resource Metadata (RFC 9728), which tells her client who issues tokens. Second, the client determines that authorization server's endpoints and supported capabilities through authorization server metadata discovery, using either RFC 8414 metadata or OpenID Connect Discovery 1.0; clients MUST support both.

Beatriz should build both parts into her client. Implementations MUST follow the specification's normative Authorization Server Discovery requirements when doing so.